**Q: What's the smallest working example of asking Claude a question from Java?**

Build a `MessageCreateParams` with a model, a token limit and a user message, then pass it to `client.messages().create`. This example uses Claude Opus 5.6 through the Anthropic Java SDK:

```java
import com.anthropic.client.AnthropicClient;
import com.anthropic.client.okhttp.AnthropicOkHttpClient;
import com.anthropic.models.messages.MessageCreateParams;
import com.anthropic.models.messages.Message;

AnthropicClient client = AnthropicOkHttpClient.fromEnv();

MessageCreateParams params = MessageCreateParams.builder()
    .model("claude-opus-5-6")
    .maxTokens(16000L)
    .addUserMessage("What is the capital of France?")
    .build();

Message response = client.messages().create(params);
```

The reply comes back as a `Message`. Check your import, since `com.anthropic.models.beta.messages` defines a class with the same `MessageCreateParams` name for `client.beta().messages()`. With `client.messages()`, use the one from `com.anthropic.models.messages`.